**Decision guide: running Claude Code 2.1.328 from a host program**

A host is a program that drives Claude Code, for example through `claude -p`, the Agent SDK or an app that embeds it. Version 2.1.328 gave hosts several choices to make.

**Should a resumed run execute a deferred tool call?** A hook may have deferred a tool call in the session. If `claude -p --resume` and `--continue` should not run that call, use `CLAUDE_CODE_DISABLE_DEFERRED_TOOL_RESUME`, which was added so a host can stop it.

**Do subagents start subagents of their own?** Check whether this is set:

```
CLAUDE_CODE_FORK_SUBAGENT=0
```

When it is, subagents in `claude -p`, the Agent SDK, desktop and VS Code wait for their own subagents by default. In `claude -p`, a background subagent and those it waits for count against one 10-minute wait. If chains need longer, raise `CLAUDE_CODE_PRINT_BG_WAIT_CEILING_MS`.

**Does your app want `allowManagedModsOnly` on?** Apps that embed Claude Code can switch on this option of the policy plugin. Expect an admin's managed settings to take precedence over what the app sets.

**How will a sandbox that can't start be reported?** Unless `sandbox.failIfUnavailable` is set, the next sandboxed Bash command is refused, and the refusal says that the sandbox is off for the session.

**Does a PermissionRequest hook rewrite shell commands?** Compare its results with the sandbox exclusions, because a command rewritten to a sandbox-excluded command runs outside the sandbox.